At a small hotel, the front desk assistant is consulted perhaps every half hour. Each query from its PHP backend carries the same long property handbook as the system prompt for Claude Opus 5.6, and the developer wants the stored copy to last through those quiet stretches.

Prompt caching, which stores a marked part of the prompt for reuse, offers a one-hour TTL (time to live). The Anthropic PHP SDK selects it with a `ttl` key of `'1h'` inside the block's `cacheControl`:

```php
$message = $client->messages->create(
    model: 'claude-opus-5-6',
    maxTokens: 16000,
    system: [[
        'type' => 'text',
        'text' => $handbook,
        'cacheControl' => ['type' => 'ephemeral', 'ttl' => '1h'],
    ]],
    messages: [['role' => 'user', 'content' => $question]],
);
```

The type remains `'ephemeral'`. Whether later queries hit the cache shows in `$message->usage->cacheReadInputTokens`.